# Three events that describe a Claude Code turn

Claude Code can export events through OpenTelemetry (OTel) once `CLAUDE_CODE_ENABLE_TELEMETRY=1` is set and `OTEL_LOGS_EXPORTER` is configured. Three of these events record the outline of a turn: what was asked, what Claude said, and which tools ran.

**The prompt.** `claude_code.user_prompt` is logged when a prompt is submitted. The name suggests a person at the keyboard, but the event also fires on turns that Claude Code starts on its own. Its `event.name` is `"user_prompt"`. Alongside the standard attributes it carries `event.timestamp` in ISO 8601 format, `prompt_length`, and `event.sequence`, an ordering counter kept per Claude Code process.

**The reply.** `claude_code.assistant_response` comes in two kinds, and the `tool_use_id` attribute distinguishes them. Without that attribute, the event is a text reply: it is logged after an API request that returns text content from the model, and it includes only the response's text blocks. With the attribute (Claude Code v2.1.332 or later, and only while response text is included in the export), the event holds a message that Claude wrote to the user by calling a tool. The event also reports `model`, an identifier such as "claude-sonnet-5", and `query_source`, the subsystem that issued the request. Example values are `"repl_main_thread"`, `"compact"`, and `"agent:custom"`, the last of which marks a user-defined subagent.

**The tool run.** `claude_code.tool_result` is logged when a tool completes execution. A rejected tool call produces no tool result event, so rejections have to be read from the tool decision event instead.